**Scenario: a phone, a tablet, and a friend who wants the same Claude widget**

Theo, a Pro subscriber, had Claude for Android make him a reading-list widget. Custom widgets like this are in beta on the Pro, Max, and Ultra plans. He uses both an Android phone and an Android tablet, which raises a few questions.

**What does a device need?** It must run Android 12 or later, with the latest Claude app and Android System WebView 140 or later.

**How is a widget placed without the chat?** Theo touches and holds the home screen, taps "Widgets," finds Claude, adds Widget in the size he wants, and picks his from the list. It works in the default home app and isn't designed for the lock screen.

**Will the list match on both devices?** It won't. Lists, counts, and other entries are saved on the device where they were entered. They don't sync and aren't included in backups, although a widget can send them to a connected app, an allowed site, or Claude. Using Log out of all devices ends his session and loses them, as does signing out, an expired session, uninstalling Claude, or clearing its storage.

**What if he requests a change on the other device?** Changes usually install by themselves. The widget shows "Update" instead when the request came from another device and the widget uses a connected app or Claude, or sends his text to a website. It does the same whenever it has a scheduled task. The old version runs until he updates, and a version needing more access asks first.

**Can his friend get a copy?** Sharing isn't possible, so she asks Claude for her own. The newest Opus or Sonnet model makes the best widgets.